**Why a skills-directory plugin won't load in Claude Code**

A skills-directory plugin can fail to load in Claude Code because of a choice made in the organization's managed settings. The sign is a message containing `won't load as a plugin because your organization's managed settings set "strictPluginOnlyCustomization"`. The managed setting responsible is the one quoted at the end of that text, `strictPluginOnlyCustomization`, which can block plugins of this kind.